**The idempotent `initialize` control request**

The `initialize` control request became idempotent in version 0.3.161 of the Claude Agent SDK for TypeScript, meaning that repeating it gives the same outcome. A second `initialize` returns the same success payload as the first, where earlier versions answered with an `Already initialized` error. In that release `ControlResponse` also gained an optional `pending_permission_requests` field, mirroring the one on `ControlErrorResponse`.